**Footnotes for a Cowork usage dashboard**

A dashboard fed by the Claude Enterprise Analytics API needs caveats beside its connector charts. The wording below suits an organization that runs Cowork sessions in the cloud, that is, in Anthropic-managed environments instead of on users' machines.

¹ **Break in series, November 9, 2026.** `connectors_used_count` rises on this date with no change in use. History is not restated, so totals before and after are not comparable.

² **Break in series, December 14, 2026.** `distinct_connectors_used_count`, `distinct_user_count` and `unclassified_call_count` can rise although use stays the same. Earlier dates keep their old values, and totals should not be compared across the break.

³ **Read and write calls.** A fall in `read_call_count` or `write_call_count` on December 14, 2026 can come from some calls moving into `unclassified_call_count`. Comparing totals across that date is again invalid.

⁴ **Session counts, all dates.** In connector usage, `distinct_session_connector_used_count` can leave out many cloud sessions, in both `cowork_metrics` and `chat_cowork_unified_metrics.sessions`.

⁵ **Restricted organizations, all dates.** The three numbers in note 2 can be low where customer-managed encryption keys (CMEK) are used, and likewise under some other data-handling restrictions. Ask the Anthropic account team whether one applies before deciding to show this note.

⁶ **CMEK organizations only.** Anthropic omits some details of Claude Code and Cowork use from usage analytics in order to protect the organization's data. Code-change numbers and skill numbers can therefore be zero or lower than actual use and are not a measure of Claude Code or Cowork usage. Connector numbers can be low as well.